**Shared-link and file-request tools in the Dropbox connector for Claude**

The Dropbox connector for Claude, which connects a user's Dropbox files directly to Claude, has two matching groups of three among its 19 tools. The shared-link group consists of `create_shared_link`, `get_shared_link_metadata` and `list_shared_links`. The file-request group consists of `create_file_request`, `get_file_request` and `list_file_requests`. In each group, one tool name begins with "create", one with "get" and one with "list".